When choosing tools for a Claude agent, a developer could write one tool per specific problem or offer general tools that Claude mixes creatively. The second option is the one that makes agents effective. A tool such as `bash`, which runs commands, is useful for many tasks, while a tool such as "Install Dependencies" handles a single one. The Claude Academy course on Claude with Google Cloud's Vertex AI states this preference as its key best practice for agents: provide reasonably abstract tools rather than hyper-specialized ones.